Priya runs support operations and is building her first integration. She wants her server to learn when someone tags an AI agent in a Linear issue, and she assumes it must ask Linear for news every few seconds or keep a line open all day.

Neither is needed. The setup guide (`skill.md`) for the Linear × Claude Managed Agents quickstart in the anthropics/claude-quickstarts repository describes the tool for this, a webhook, as "call me when something happens". A webhook is an HTTP POST that a service sends to a URL you gave it, with a small JSON body describing an event. Priya registers her URL once, and the service calls it whenever the event fires. Because the service makes the call, her server does no polling and holds no connection open. In this quickstart, Linear's calls arrive at the route `/linear-webhook`.